`stop_reason` is the Claude API response field that shows when Claude is calling tools: its value in that case is `tool_use`. The calls themselves arrive as `tool_use` blocks in the assistant turn, each one a request to run a tool. Their number is not limited to one. With parallel tool use, on by default for supported models such as `claude-opus-5-6`, a single assistant turn can contain several `tool_use` blocks.